**Q: Claude Code says my org only allows MCP servers "that plugins provide." I assumed that meant I was missing from an allowlist, but our admin swears we don't have one. What's going on?**

Your admin can be right, because this error comes from a different setting: `strictPluginOnlyCustomization`. When it is `true`, or when its list includes `mcp`, running `claude mcp add` in Claude Code fails with:

```
Cannot add MCP server: your organization's managed settings allow only MCP servers that plugins provide
```

With `mcp` in that list, users can't add servers through `~/.claude.json` or `.mcp.json`. Skills-directory plugins stop loading as plugins, while servers from other plugins still load. Ask your admin to check that setting.